# Migration note: change the model before relying on resumption

A successful request is not proof that a Claude model supports Resumable Messages. This beta feature, enabled with the `resumption-2026-10-08` header and `"resumption": {"type": "enabled"}`, lets a long response pause and finish in a later request by means of a resumption token. Models earlier than the supported ones accept such a request, but the only place where they can pause is directly after a server tool call or a server tool result. A service that writes long plain text on an earlier model therefore can't count on a pause in the middle of that text.

## Choose a target

These models support the beta on the Messages API:

| Family | Versions |
| --- | --- |
| Claude Opus | 5.6, 5.5, 5, 4.8 |
| Claude Sonnet | 5.6, 5.5, 5 |
| Claude Haiku | 5.5 |
| Claude Fable | 5.2, 5.1, 5 |
| Claude Mythos | 5.2, 5.1, 5 |

The table holds for the Claude API, for Claude Models on Google Cloud (both Anthropic managed and Google managed), and for Microsoft Foundry hosted on Anthropic. Other platforms have their own lists.

## What the move doesn't fix

Two limits remain on a supported model such as Claude Sonnet 5.6.

1. **Resuming adds cost.** Output from the earlier requests of a turn is counted as input on every request that resumes it, so revise the budget for long turns.
2. **A token isn't guaranteed.** Some requests, among them those with a strict tool or an output format, have fewer points at which they can pause. Keep the code that handles a response that stops without a token.